**Am I right that a FHIR R4 Encounter is valid without a `subject` or a `period`? A teammate wants our validator to reject those.**

You are right. According to the fhir-developer skill in Anthropic's Claude for Healthcare plugin, making `subject` or `period` required on an Encounter is a common mistake. Both fields have cardinality 0..1, which makes them optional. The only required fields on an Encounter are `status` and `class`. Cardinality states how many times a field may appear, and the skill's rule is to validate a field as required only when its cardinality starts with "1", as in `1..1` or `1..*`. Your validator should return 422 when `status` or `class` is missing and should not reject an Encounter for lacking `subject` or `period`.